**`turn.start` (Claude Code mods)**

`turn.start` fires when a turn begins, a turn being everything Claude does in answer to one prompt. It is one of three events a Claude Code mod handles to follow a turn, with `turn.step` and `turn.complete`. A hook on it can only observe. The event's `e.turnId` identifies the same turn in the other two events. A subagent's turn also fires it, with `e.agentId` set, which requires Claude Code v2.1.299 or later.

```javascript
on('turn.start', async ($, e, next) => {
  $.ui.log('turn ' + e.turnId + ' began')
  return next(e)
})
```